**Do I have to switch off every unwanted tool by name in `agent_toolset_20260401`? I'd rather list only the ones my agent may use.**

You can write an allowlist. In Claude Managed Agents (beta), the toolset's `default_config` covers the tools you don't configure individually, so put `"enabled": False` there. Then turn on each tool you want with an entry in `configs`. With the Python SDK, pass this as the `tools` argument of `client.beta.agents.create`:

```python
tools=[{
    "type": "agent_toolset_20260401",
    "default_config": {"enabled": False, "permission_policy": {"type": "auto"}},
    "configs": [{"name": n, "enabled": True}
                for n in ("read", "glob", "grep", "web_fetch", "web_search")],
}]
```

The agent ends up with those five tools and nothing else from the toolset. Edit the tuple to change the allowlist: a code reviewer, for example, could get just `read`, `glob` and `grep`.